# Runbook: switching a workstation between staging and production profiles

Teams that call the Claude API through Workload Identity Federation (WIF) often keep one profile per environment. A profile is a named configuration file read by both the Claude SDK and the `ant` CLI. It lets you change environments without editing code, and it lets you ship federation parameters inside a container image.

**Change the standing choice.** Run:

```
ant profile activate production
```

The command writes the name into `<config_dir>/active_config`, a one-line file in the configuration directory. It is not the only writer. `ant auth login` also writes that file when the login names a profile, or when the file doesn't exist yet.

**Override the choice for one shell.** Set the variable:

```
export ANTHROPIC_PROFILE=staging
```

**Know which name wins.** The active profile name comes from the first of these that applies:

1. `$ANTHROPIC_PROFILE`.
2. The contents of `<config_dir>/active_config`.
3. The literal name `default`.

A shell that still exports `ANTHROPIC_PROFILE=staging` therefore stays on staging after you activate `production`. Unset the variable to let the file decide.

**Remember the other tools.** Claude Code and the Claude Agent SDK follow the same three steps, so a federation profile selected this way authenticates them too, with no extra setup.

**Check for competing credentials.** In the Claude SDK, a constructor argument, `ANTHROPIC_API_KEY` or `ANTHROPIC_AUTH_TOKEN` ranks above any profile. A complete set of federation environment variables ranks below `ANTHROPIC_PROFILE` but above the profile named in `active_config`.